**Code review: adding a Claude Code workflow to a public repository on Google Cloud's Agent Platform**

This pull request adds `.github/workflows/claude.yml` to run the Claude Code GitHub Action through Google Cloud's Agent Platform. The repository is public and has the official Claude GitHub App installed.

**Comment 1, triggers (approved).**

```yaml
on:
  issue_comment:
    types: [created]
  pull_request_review_comment:
    types: [created]
  issues:
    types: [opened]
```

These events cover new issue and PR comments, new review comments, and newly opened issues. The job's `if` looks for `@claude` in a comment's body or in an issue's body or title. Because this repository is public, any user who comments with the trigger phrase starts the workflow.

**Comment 2, step order (change requested).** The credential steps come before `anthropics/claude-code-action@v1`, and that action is what checks the commenter's write access. A stranger's `@claude` comment is rejected only after the credential steps, including the Google Cloud sign-in, have run, which adds audit-log entries and consumes Actions minutes. Please add a step that verifies write access and put it before the credential steps.

**Comment 3, GitHub identity (change requested).**

```yaml
github_token: ${{ steps.app-token.outputs.token }}
```

This line and the "Generate GitHub App token" step were copied from the example, which assumes a custom GitHub App. With the official Claude GitHub App, delete both. If we had picked GitHub's automatic token, we would delete the step and write `github_token: ${{ secrets.GITHUB_TOKEN }}`.

**Comment 4, `.gitignore` (change requested).** `google-github-actions/auth@v2` writes a credentials file into the checked-out repository. Add this pattern so that the file isn't committed:

```
gha-creds-*.json
```

The pattern must be in the `.gitignore` file of each branch that Claude commits to, not only the one this pull request targets.